# Design Note: Conventions for Our Claude Code Posts

**Goal.** The person championing Claude Code on our team should be able to spread useful practice without the role becoming a second job.

**Decision 1: posts describe techniques.** A post should give colleagues something they can reuse tomorrow. Reports of completed outcomes, such as "I closed eight tickets this week" or "Claude is really good; you should try it", are status updates. We prefer techniques because they compound as they move through a team, which status updates never do. Two posts show the intended shape:

> I configured a Stop hook in Claude Code so I get a desktop notification when a long task completes. Configuration is in the thread.

> Running `/init` in Claude Code generates a `CLAUDE.md` from the repository, so the assistant stops re-asking about our conventions.

Each names a Claude Code feature and its effect. The first teaches that a Stop hook can alert you at the end of long-running work. The second teaches that one command produces a `CLAUDE.md` file from the repository.

**Decision 2: capture in the moment.** A win is recorded when it happens, with a screenshot and one or two sentences. We avoid formal write-ups for these posts.

**Decision 3: answer once, in public.** Questions are answered in the shared channel. When someone later asks again how the Stop hook was set up, the champion links back to the earlier answer.

**Decision 4: the team fills the weekly thread.** For the weekly show-and-tell thread, the champion posts the opening prompt and the rest of the team supplies the content.